**Q: Trying to make sense of an invoice from February 2026. We sent Claude Opus 4.6 prompts of around 400k tokens. Was that billed at normal rates back then?**

No, long context pricing applied. On February 5, 2026, the 1M token context window became available in beta for Claude Opus 4.6, joining Claude Sonnet 4.5 and Claude Sonnet 4, and requests exceeding 200k input tokens were subject to long context pricing. A 400k-token prompt was past that threshold. The situation changed on March 13, 2026, when the 1M token context window left beta for Claude Opus 4.6 and Claude Sonnet 4.6 at standard pricing with no beta header required, while remaining in beta for Claude Sonnet 4.5 and Claude Sonnet 4.